# How to run Claude Science code directly on a Windows PC

Claude Science normally runs code on a Windows PC inside a virtual machine, which is separate from your other software and from files you haven't added. Running directly skips the virtual machine so that code can use your GPU and installed software.

**Check the requirements**

- The Claude desktop app must be version 19.28495 or later.
- The PC must run Windows 11 24H2 or later with the November 2026 update.
- An Arm PC needs the Arm version of the app, 19.39161 or later. Windows 11 26H1 isn't supported yet on Arm PCs.
- On Team and Enterprise plans, an Owner must allow running code directly.

**Weigh the risk**

Your files are less protected than in the virtual machine, and malicious code could reach them. Code can also permanently delete files in the folders you add.

**Turn it on**

1. Open a Claude Science chat that uses your PC.
2. Select **Compute**.
3. Select your PC.
4. Turn on **Run directly on this PC**.

The switch is not a per-chat setting. Once it is on, it applies to all your Claude Science chats on that PC.

**If the PC can't run the virtual machine**

There is a second route for a PC that can't run the virtual machine at all. With desktop app version 19.39161 or later, the chat offers to run code directly, and you accept by selecting **Turn on**. The same warning holds on this route: files have less protection than the virtual machine would give them.